# Design note: a product usage dashboard built on activity summaries

**Goal.** Show which parts of Claude the company's employees use, with an optional view per RBAC group. The organization is on a Claude Enterprise plan, so the dashboard reads the Claude API's beta Get Activity Summaries endpoint with a key that has the `read:analytics` scope.

**Base request.**

```bash
curl -G https://api.anthropic.com/v1/organizations/analytics/summaries \
    -H 'anthropic-version: 2026-10-21' \
    -H "Authorization: Bearer $ANTHROPIC_API_KEY" \
    -d 'starting_date=2026-09-01'
```

The job sends `anthropic-version`, although this endpoint treats the header as optional.

**Panels.** Every daily entry already contains prefixed active user counts, so one response feeds all panels. Eight prefixes exist, each with a daily, a weekly and a monthly count:

| Prefix | Sample field |
|---|---|
| `chat_` | `chat_daily_active_user_count` |
| `cowork_` | `cowork_weekly_active_user_count` |
| `chat_cowork_unified_` | `chat_cowork_unified_monthly_active_user_count` |
| `claude_code_` | `claude_code_daily_active_user_count` |
| `claude_design_` | `claude_design_weekly_active_user_count` |
| `claude_tag_` | `claude_tag_monthly_active_user_count` |
| `office_agent_` | `office_agent_daily_active_user_count` |
| `science_` | `science_weekly_active_user_count` |

The science panel also displays `science_entitled_user_count`.

**Group picker.** A selected group is sent as `filter[]=rbac_group_id:{id}`. No id conversion is needed, because the filter takes a bare group UUID or a tagged `rbac_group_...` id, which is the form emitted in responses and by the spend-limits API. Seat, invite and adoption figures are hidden in this view, since they are null on group-scoped rows.

**Response size.** The job does not set `limit`. That optional parameter has a range of 1 to 1000 and a default of 100, but it does not yet shorten the series, which currently comes back whole in one page. The dashboard narrows results through `starting_date` and `ending_date`.